**Pricing keys in Claude Desktop on 3P**

`inferenceModelPricingEnabled`, `inferenceModelPricingMultiplier` and `inferenceModelPricing` manage the cost display in Claude Desktop on 3P (third-party). In the app, the first is called Show estimated cost, the second Price multiplier and the third Model pricing. These managed-configuration keys sit in the Connection category, and each has the Admin Console badge, meaning it also works with Admin Console deployments.